**What one element of `InputExamples` contains**

Each element of `InputExamples` on `anthropic.ToolParam` is a `map[string]any` representing a single example input for a Claude API tool. For a schema that defines `order_id` as a string, the map `{"order_id": "A-1001"}` is such an element. In the Anthropic Go SDK the field is non-beta, so it needs no header.

```go
InputSchema: anthropic.ToolInputSchemaParam{
    Properties: map[string]any{"order_id": map[string]any{"type": "string"}},
    Required:   []string{"order_id"},
},
InputExamples: []map[string]any{{"order_id": "A-1001"}},
```